**Which of my apps can Claude Duet reach? I already use QuickBooks and Slack with Claude.**

Both are covered. Claude Duet works with the connectors you've connected in Claude, meaning the links that let Claude use an outside app. Examples include Gmail, Google Calendar, Google Drive, Slack, QuickBooks, HubSpot, Docusign, and Calendly. Because Claude Duet runs on your Claude account, those connectors are available from your first message, and you manage access in your Claude settings. Claude Duet is a research preview for invited users on Pro, Max, and Ultra plans in the US, India, Indonesia, Brazil, and Japan, and it isn't available on Enterprise plans yet.